Before releasing a community choir's rehearsal app on Android, Kwame adds a menu that lets singers choose the language of the meeting. He wonders whether a half-filled or mistyped choice could cause trouble.

It could. The app embeds meetings through the Zoom Meeting SDK for React Native and passes the language value to `updateMeetingSetting`. The Zoom plugin in Anthropic's knowledge-work-plugins GitHub repository has a React Native troubleshooting guide that flags this under the heading "Android language crash risk." Its instruction reads: "Avoid passing partial/invalid language values to `updateMeetingSetting`."

Kwame acts on the warning by finding each place where his code sends a language value to `updateMeetingSetting`. He makes sure that the value is complete and valid before the call, and that an incomplete or invalid one is never passed along.